`inference_geo` and `server_tool_use` are nullable fields of the `BetaUsage` object in the Claude beta Messages API.

```
inference_geo: string or null
server_tool_use: BetaServerToolUsage or null
```

The `inference_geo` field is a string naming the geographic region where inference was performed for the request. The `server_tool_use` field holds a `BetaServerToolUsage` object that gives the number of server tool requests. Either one may come back as null.